Claude Enterprise, Anthropic's offering for deploying Claude to a workforce, lets admins define groups, roles, and capabilities. Those definitions govern exactly which people can use which products and connectors. The products that come with Claude Enterprise include Chat, Claude Cowork, and Claude Code, and connectors link Claude to tools such as Gmail, Google Drive, and Slack. This admin control belongs to the identity and access features of Claude Enterprise.